Empty droplets, debris and poorly captured cells can appear in single-cell RNA-seq data as cells with few counts. When the per-cell totals split into two peaks, high-quality and low-quality cells may have been mixed together. Typical totals fall between 500 and 50,000 UMI/reads per cell, though the protocol shifts that range. The metric behind all of these observations is count depth, as described in `scverse_qc_guidelines.md`, the scverse reference document in the single-cell-rna-qc skill of Anthropic's bio-research plugin.